# The life of a federated request in Claude Tag

This walkthrough follows one request from a Slack channel to a customer system under Claude Tag's Federated agent access.

**Matching.** Claude's sandbox sends a request that needs one of your systems. Agent Proxy, the component that forwards such requests, looks at the destination and matches it to a federated connection that applies to the channel. A match exists only after an admin has connected the system and applied the connection to that channel, and before then no token is issued. An allowed domain that covers the same host is an exception to watch, since the request can then leave without a token.

**Issuing.** Anthropic creates an identity token, a JSON Web Token (JWT) that it signs and that expires after 10 minutes. The audience identifies the destination. The subject follows the pattern `wimse://identity.anthropic.com/org/<your organization ID>/agent/<agent ID>`.

**Accepting.** What happens next depends on the connection type:

- A gateway verifies the token itself.
- AWS or Google Cloud trades it for a short-lived cloud credential.
- Your authorization server trades it for an access token.

**Forwarding.** Agent Proxy attaches the result to Claude's request and sends it on. For AWS, it signs the request with the credential instead.

**Reuse.** Gateways are the one case in which a token is presented more than once. Within a session, Claude keeps using a token for requests to the same gateway for about five minutes, or until that gateway answers 401 to it. A busy session can have many tokens in use at the same time. With an AWS role, a Google Cloud identity or an authorization server, each token serves a single exchange.